Reading a child organization's Plugin versions with one parent-wide key is possible in the Claude Plugins API for Claude Enterprise, except where HIPAA readiness is enabled. The key needs the `read:org_audit` scope or the `read:compliance_org_data` scope (the latter only with the Compliance API enabled), and it must have been created for all of the parent's linked organizations. The request to List Plugin Versions then names the child, either by UUID or by an ID starting with `org_`, in the `organization_id` query parameter.